**`getAsyncTask` (Zoom Revenue Accelerator API)**

`getAsyncTask` is the operation ID of the endpoint that polls an async task result in the Zoom Revenue Accelerator API. The request is a GET, and the task is identified by the `{taskId}` path parameter:

```
GET /zra/crm/tasks/{taskId}
```

It is one of the 12 operations under the CRM tag in the Revenue Accelerator reference of the partner-built Zoom plugin, which is kept in the anthropics/knowledge-work-plugins repository.